To be sure it has the newest earnings release, Claude is told to begin by writing today's date down explicitly, then to search for "latest earnings," then to verify the release date, and finally to identify the quarter from the headline and the release date printed on the document itself. All four steps are marked mandatory in the workflow of the earnings-analysis skill, part of the earnings-reviewer plugin in Anthropic's anthropics/financial-services repository.